One experiment convinced a developer at a tile manufacturer that user deletions don't matter: she deleted a conversation in Claude's classic browser side panel, and it was still there in the API. She set the export to run only on request.

The test covered one of three kinds of Claude in Chrome conversation in the Compliance API (Claude Enterprise). A captured local session is not removed when the user deletes the conversation or the scheduled shortcut, a saved prompt that runs on a schedule, that started it. Remote sessions (`cowork_remote`) and chats behave differently: after a user deletes one, the API no longer returns its message content.

Retention can also remove conversations before anyone exports them. The job belongs on a regular schedule, covering local sessions, remote sessions and chats on each run.